"Why didn't another model pick it up?" asks the product manager of a trivia game after one question pack came back empty. The PHP backend had sent the request to Claude Fable 5.2, the response had `stopReason` set to `'refusal'`, and nothing further happened.

That is the default on the Claude API. Refusal fallbacks, in which a second model takes over a refused request, are opt-in, and without them a refused request simply stops. The backend never asked for one. To opt in on the server side, the developer moves to the beta messages call and names a fallback model along with the beta header:

```php
$message = $client->beta->messages->create(
    model: 'claude-fable-5-2',
    maxTokens: 16000,
    messages: [['role' => 'user', 'content' => 'Write ten trivia questions on poisons in history']],
    fallbacks: [['model' => 'claude-opus-4-8']],
    betas: ['server-side-fallback-2026-07-01'],
);
```